**Q: I'm new to aid work. Can't humanitarian groups just change a program when conditions on the ground shift? Why would the IRC care so much about fast data?**

Changing course is harder than it sounds, according to Kristy Crabtree of the International Rescue Committee (IRC). Speaking with Anthropic about the IRC's Claude dashboard pilot in Burkina Faso, she said getting funding for a program takes a lot of advance planning. If the IRC proposes a mobile outreach program, it will run that program even if things change. Her example was a flood or drought that no one could have planned for, after which a community-based model for providing services would be more effective. Even when the IRC learns this in real time, she said, it can be difficult to pivot. This was her explanation of why data agility is crucial in humanitarian work.